`ContentBlock` is a union type in the Model Context Protocol (MCP) schema, version 2026-07-28. A value of this type is one of five content types: `TextContent`, `ImageContent`, `AudioContent`, `ResourceLink` or `EmbeddedResource`. Each member carries its own `type` string: `"text"`, `"image"`, `"audio"`, `"resource_link"` and `"resource"`, in that order.

```ts
ContentBlock:
  | TextContent
  | ImageContent
  | AudioContent
  | ResourceLink
  | EmbeddedResource
```